**Hook approvals for file edits in plan mode**

*I assumed my auto-approve hook would wave edits through no matter what. Then I put Claude Code in plan mode and it seemed to stop mattering. Why?*

Plan mode limits what a hook's approval can do. `PreToolUse` is the hook event that fires before a tool runs, and when such a hook returns `"allow"` for a file edit while Claude Code is in plan mode, the edit is treated as if no hook existed. It gets the same prompt, block, or approval that it would otherwise get.

You can lift this limit on hook approvals in two ways: approve the plan, or switch to another permission mode. Even then, an `"allow"` from the hook doesn't bypass deny rules from settings.